Among the Claude API models priced at $10 per million input tokens and $50 per million output tokens, only the prompt cache read price varies. Reading a million cached tokens costs $1 on Claude Fable 5 and Claude Mythos 5, but $0.25 on Claude Fable 5.1 and Claude Mythos 5.1. Cache writes are the same on all four models: $12.50 per million tokens for the 5-minute cache and $20 per million for the 1-hour cache. The two Mythos models are limited-availability releases.